A consultant will share a dashboard that his client's staff open on laptops and wide monitors alike. Before sending it, he checks whether the trend graph and the comparison graph follow the same sizing rules. They do. In the `/build-dashboard` skill, part of the data plugin in Anthropic's knowledge-work-plugins GitHub repository, both `createLineChart` and `createBarChart` open their Chart.js `options` block with the same two settings:

```javascript
options: {
    responsive: true,
    maintainAspectRatio: false,
```

So each of the two chart types has responsive sizing switched on and aspect-ratio preservation switched off. This fits the skill's wider aim of a responsive design that works on different screen sizes, laid out with CSS Grid or Flexbox. When he adds another line or bar chart through these functions, it carries both settings without extra configuration.